After one file has been read and just ahead of the call that reads the next, an agent on `claude-opus-5-5` may leave a brief message for whoever is watching, saying what the first file showed and where it will look now. That message is addressed to a human observer and is distinct from the model's reasoning. Its position is directly in front of the tool call it introduces. Claude Platform calls it a progress update, and its display setting on the Messages API is in beta (`thinking-display-updates-2026-08-18`).